Flexible-grouping language is one of four elements that English language arts rule R5 of Anthropic's `k12-lesson-differentiation` skill requires in every differentiated lesson. It lives in the teacher plan. The wording ties each tier assignment (below, at or above level) to evidence from the current lesson and states explicitly that the assignment can be revised based on formative check results. It must not set up static reading-level tracks.